# Review comments on an onboarding draft: "How our Claude chat app works"

A new engineer wrote a short summary of the team's chat application, which uses Claude on AWS Bedrock (Amazon Bedrock). The draft read:

> "The user sends a message, our app passes it to Claude, and Bedrock shows the answer in the chat."

**Comment 1: name the component that makes the call.** "Our app passes it to Claude" skips the mechanism. The server calls AWS Bedrock by using the Bedrock client. That client lives on our server, and it is what sends the request.

**Comment 2: say which model answers.** "Claude" leaves the model unspecified. The request has a model ID, and that ID picks the model that processes the request and produces the text, for example Claude Haiku or Claude Sonnet.

**Comment 3: correct the last step.** AWS Bedrock does not put anything on the user's screen in this flow. It returns an assistant message, the message containing the generated text, to the server. The server then forwards the response to the browser, and the chat interface displays it.

**Suggested rewrite:**

> "The user submits text in the web interface, and our server receives it. The Bedrock client on the server sends AWS Bedrock a request with the user message and a model ID. The model selected by that ID generates text, and AWS Bedrock returns it in an assistant message. Our server forwards the response to the user's browser."

The rewrite covers the full round trip in order, from the submitted text to the reply the user reads.